Crossword Puzzle Maker, made by Pagespool, is listed in the Claude marketplace with the developer tier Verified. The tier concerns who the developer is: verified plugins come from developers whose identity Anthropic has verified. The plugin itself lets a user ask Claude for a crossword about a topic, a list of words or a person and get a sheet to print.